`stop_reason` on a Claude API message is one of the exit checks in the Claude Cookbook latency guide's baseline agent loop (Python). A value of `"max_tokens"` or `"refusal"` ends the task, which is then counted as wrong.

```python
if m.stop_reason in ("max_tokens", "refusal"):  # counts as wrong
    break
```

A separate rule covers replies `m` that contain no `tool_use` block. The first time that happens, the loop appends one reminder as a user message and calls the model again. A later reply without a tool call finishes the task with nothing recorded.